**Required-field validation in an eval runner**

Required-field validation is the runner's guard against incomplete results in an eval of a Claude app. When a case succeeds but lacks a required field, the runner raises an exception and does not write the row. In this Python sketch, `row` is the result of a successful case:

```python
for field in ("cost_usd", "latency_s", "usage"):
    if field not in row:
        raise RuntimeError(f"missing required field: {field}")
```

The gap then surfaces as an error instead of passing for a measurement.